Self-hosted sandboxes in Claude Managed Agents (beta) execute tools in a container that the developer controls, driven by a worker that polls outbound. They differ from cloud sandboxes in how deliverables leave the session: `/mnt/session/outputs/` is absent, and the worker uploads no deliverables. The developer picks an output directory under the working directory, states its full path in the agent's system prompt, and gathers the files from it directly.